# How to prepare budget scenarios for a board call with Claude

Use these steps when a meeting is close and you need to see which of several budget futures is the most painful. A chat in the Claude app replaces the routine of duplicating spreadsheet tabs and editing figures in each.

1. **Type your numbers into the chat.** There is nothing to upload. Give the overall budget and the rough percentage that goes to each main category. Precision isn't required, because you are comparing shapes and not producing a budget.
2. **Say what might change.** Name the uncertainty, such as a grant that could end, and list the futures you want, for example losing it, staying flat, and growing a little.
3. **Mention the deadline or decision.** Including "board call in an hour" lets Claude know that you want the overall picture fast, as opposed to a model for finance.
4. **Ask for the comparison.** Claude draws the scenarios as adjacent stacked bar charts, and a toggle flips them between dollar amounts and percentages.
5. **Request your talking points.** The bars show the shape, but a board needs a sentence. Try:

> For each of the three scenarios, write me the one sentence I'd say to the board. The real tradeoff, not the numbers.

6. **Take the chart into the meeting.** Hovering over it brings up options to copy it as an image, which suits a board deck. If you would rather open it live and click through each scenario while the board watches, ask Claude to turn it into an artifact, a version of the chart that you can pull up during the meeting.